`thinking: {"type": "adaptive", "display": "summarized"}` is the Claude API request setting that yields a summary of how Claude arrived at a ticket's label. The summary comes back in the response's `thinking` blocks. Claude can skip thinking on a simple ticket, so the list of those blocks may be empty. This Python SDK call collects whatever is present:

```python
import anthropic

client = anthropic.Anthropic()
classification_prompt = "Classify this ticket's intent: <request>Where is my order?</request>"

message = client.messages.create(
    model="claude-haiku-5-5",
    max_tokens=2048,
    thinking={"type": "adaptive", "display": "summarized"},
    messages=[{"role": "user", "content": classification_prompt}],
)
thinking_blocks = [block for block in message.content if block.type == "thinking"]
```